**Q: My Claude Code session is holding a few messages from other sessions. What happens to them if I switch permission modes now?**

It depends on whether the switch changes the session's permission-mode class. For incoming cross-session messages, Claude Code groups sessions into two classes: those that bypass permission prompts and those that prompt. If your session's class changes while messages are held, Claude Code re-applies the inbound rules, delivers the messages those rules now accept, and shows a notice.

For example, under the default rules a bypassing session holds messages from senders that don't identify as bypassing. Move it to a prompting mode such as `acceptEdits`, and those messages become acceptable and get delivered.